**I'm new to the Claude API. With a schema set on Claude Opus 5.6, can I just grab the JSON or run the tool call as soon as the response arrives?**

Look at the stop reason before anything else; it tells you why the response ended. With structured outputs or strict tool use (tools marked `strict: true`) on Claude Opus 5.6, three values matter:

* `end_turn` is the only stop reason at which you should use a JSON output.
* `tool_use` is the only one at which you should execute tool calls.
* `schema_enforcement_failed` means that the response didn't match your schema. Throw that response away and try the request again, with a cap on the number of retries.

On Amazon Bedrock, a schema mismatch returns an error instead of that third stop reason.